**Questions and answers: refused paths in Claude Code plugin marketplaces**

*What does this `claude plugin install` failure mean?*

```text
Cannot install my-plugin@my-marketplace: its marketplace entry path does not stay inside the marketplace directory
```

The message begins this way when the plugin's marketplace entry declares a path that Claude Code can't resolve inside the marketplace's own directory, so the plugin doesn't install or load.

*How does it look for a plugin that is already installed?*

`claude plugin list` marks the plugin `failed to load` and prints `Plugin source path refused: ./my-plugin does not stay inside its marketplace directory`.

*Which entries are refused?*

Claude Code refuses absolute paths, paths that leave the marketplace through `..`, and paths spelled like a network path. On macOS and Linux it refuses a backslash anywhere after the leading `./`. In a marketplace fetched from a remote source such as git or a URL, it refuses entries that pass through a symlink resolving outside the marketplace directory. Relative entries in a marketplace added from a direct URL to its `marketplace.json` fail as well.

*Why does a plain relative entry fail in a direct-URL marketplace?*

Only `marketplace.json` is downloaded, so no local plugin files exist for the path to name. Add the marketplace from its git repository, or ask its author to use another plugin source.

*Is `..` acceptable in a server file path if it never leaves the plugin?*

No. For MCP and LSP server files, any `..` part produces a separate error, `path not read`. The plugin maintainer keeps the file in the plugin directory and names it in the manifest or marketplace entry with a `./` path free of `..`, such as `./servers/x.json`.